**Staging is about to join production in calling Claude from AWS. My plan is to broaden the existing federation rule's prefix a little. Any objection?**

Add a new rule for staging instead. With Workload Identity Federation for the Claude API, production, staging and development workloads should each get a distinct federation rule, rather than one widened prefix that covers them all.

Lock every rule's `match` block to the narrowest scope that fits the use case. For an IAM role, set `subject_prefix` to the full ARN, `arn:aws:iam::<account>:role/<role-name>`, without a trailing `*`. For an EKS pod, use the exact `system:serviceaccount:<namespace>:<name>` value. A wide prefix such as `arn:aws:iam::123456789012:role/*` lets any principal that can assume any role in the account obtain a federated Anthropic token.